**New to this. Does the Postman connector let Claude do anything with environments?**

It does, with five tools. On its Claude marketplace listing, the Postman connector names createEnvironment, updateEnvironment and deleteEnvironment for making and changing Postman environments, plus getEnvironment and getAllEnvironments for retrieving them. The environment group mirrors the collection group in size, since both have five tools and both include one whose name begins with "getAll". Environments are also one of the areas the listing mentions when it describes automating work through Postman's MCP server.